**Q: While looping over a Claude stream, I open little OpenTelemetry spans for my own processing. I assumed they'd show up underneath the Anthropic SDK's request span, but they sit next to it. What did I misconfigure?**

Probably nothing, because that layout is expected. Any span (a timed operation in a trace) that your application starts while reading an Anthropic SDK stream becomes a sibling of the SDK's `anthropic.messages.create` span. It doesn't become a child.

If you want the request and your processing to appear together, give them a shared parent. Start one span of your own before making the streaming call, and keep it open until the read loop is done. The SDK span and the spans from your loop are then grouped under it.